**Reviewer briefing: what CI misses in anthropic-sdk-ruby**

A passing build in the repository of the Anthropic SDK for Ruby leaves several things unchecked, according to its CLAUDE.md contributor guide.

**Removed or renamed public API.** The script `./scripts/detect-breaking-changes` brings back the generated tests and `client_test.rb` from the release base and runs `./scripts/lint` over them again. No lint step type-checks `test/`, so a method or keyword that has been removed or renamed passes undetected. Treat public-surface removals as a review item. The expected sequence is a deprecation first, made of a forwarding alias plus `warn(…, category: :deprecated)`, and a removal later, in step with the other SDKs.

**Two runtimes.** The `anthropic` gem supports Ruby 3.2+, and users also run it on JRuby and Ruby 4 (Prism), which CI doesn't cover. Each has broken on load-time edge cases in the past, with bytecode precompilation of unusual syntax and constant resolution during `require` as the cited cases. Load-time code should be kept boring, and reports from those runtimes deserve serious attention.

**Formatting.** CI doesn't check it. A whole-tree `./scripts/format` therefore reflows long lines and restyles `rbi/` and `sig/` files the author never opened, and contributors should format only what they touched, for instance with `bundle exec rubocop -a <files>`. Rubocop excludes `Layout/LineLength`, so long lines never fail a build, whereas missing parentheses and trailing whitespace do.

**Weakly typed examples.** Examples are linted and type-checked, to a depth set by their `# typed:` sigil. Client and streaming examples use `typed: strong` and tool runner examples use `typed: true`. The remaining `BaseModel`/`BaseTool` DSL examples (tools, structured output, input schemas) can't type-check today and are `typed: false` or unsigilled, so Sorbet checks little there beyond syntax and constant names.